The build box for a documentation-generating agent is nearly out of space. The developer stops all the containers for the weekend, and on Monday the disk is just as full, with copies of the company's private code still on it.

This deployment is self-hosted Claude Managed Agents on Docker Compose. Each session's `/workspace` files live in a volume on the Docker host and stay there until the stack removes that volume. A stopped stack removes no volumes, so shutting it down freed nothing; the stack has to be running for it to remove them.

While a volume exists, everyone in the host's `docker` group can read its files, including clones of private repositories. Membership of that group therefore determines who on the machine can read the cloned code.